A worked example of a chat interface over a team of agents researching mergers and acquisitions on the Claude Managed Agents API exists as workshop sample code from Anthropic. Anyone using it should know its limits: nobody maintains it, contributions are not accepted, and the companies and financials it shows are invented. The project is called Deal Desk, and it lives under `production-ready-agent` in the GitHub repository anthropics/cwc-workshops.